**The invite response has a `status` field. What values should my code handle?**

Handle four: `accepted`, `deleted`, `expired` and `pending`. Those are all the statuses an invite object from the Claude API's Create Invite endpoint (POST `/v1/organizations/invites`) can have. The endpoint's example 200 response shows `"status": "pending"`.

Pending invites affect later requests in two ways. Inviting an email address that already has a pending invite fails with HTTP 400 and the error code `invite_already_exists`, and the message names the existing invite. Pending invites also count toward the member limit that Anthropic set for the organization, and reaching that limit produces HTTP 400 with `org_member_limit_exceeded`. Both codes appear in `error.details.error_code` in the response body.